**A chat file's creation time and display name**

When a file was created and what it is called are both available from the Claude Compliance API endpoint `GET /v1/compliance/apps/chats/files/{claude_file_id}` (Get file metadata). The creation timestamp arrives as a date-time string such as `2024-01-15T10:30:00Z`, in the field `created_at`. The display name, for example `quarterly_report.pdf`, arrives in `filename`, and that field is null for a file with no display name set.